A workspace rate limit of type `input_tokens_per_minute` or `input_tokens_per_minute_cache_aware` in the Claude API applies alongside the organization's limit, not in place of it. The first type counts every input token, cache reads included, and the second does not count cache reads. Whichever of the two a workspace has, the organization's limit continues to apply.